`inferenceBedrockSsoRoleName`, the Claude Desktop on 3P key that names an IAM Identity Center permission set (since 1.6259.0), also shapes how Code sessions over SSH authenticate. On a Linux or macOS host, such a session signs in with one of the host's own AWS profiles, one that uses the same AWS account and role as the app's configuration. Every user creates that profile on the host by running:

```
aws configure sso --use-device-code
```

This command works without a browser on the host.